**Receiving Zoom webhooks on a development machine**

To test webhooks against a server running locally, a developer gives Zoom Marketplace an internet-facing URL that forwards to it. With the server on port 3000 (started by `node server.js`, say), a tunnel yields output like this sample:

```
Forwarding  https://abc123.ngrok.io -> http://YOUR_DEV_HOST:3000
```

Adding `/webhook` to the HTTPS address gives the URL to register. The Zoom plugin for Claude marks ngrok as the recommended tool for this in its testing guide; it installs with `npm install -g ngrok`, and `ngrok http 3000`, run in a separate terminal, creates the tunnel.